# Design note: interpreting the outcome of a webhook endpoint deletion

An internal tool that removes organization webhook endpoints through the Claude API calls the beta method `DELETE /v1/organizations/webhooks/{webhook_endpoint_id}`. This note sets out how the tool decides whether a deletion took place.

**Success is a 200 with a typed body.** A completed call returns HTTP 200 and JSON in this form:

```json
{
  "id": "id",
  "type": "webhook_endpoint_deleted",
  "webhook_endpoint_id": "webhook_endpoint_id"
}
```

This is the `BetaDeletedOrganizationWebhookEndpoint` object. Its `type` never varies from `webhook_endpoint_deleted`, so the tool can check for that literal string. It then compares `webhook_endpoint_id`, the ID of the endpoint just deleted, with the ID that it sent. The deprecated `id` field is ignored.

**A 404 is not recorded as "already deleted".** Some cleanup tools count a `404` on a delete as proof that the resource is gone. That inference is unsafe for this method, because the same status appears when the request lacks `anthropic-beta: webhooks-2026-10-07` and when Anthropic has not yet turned organization webhook endpoints on for the organization. In neither case does the status say anything about the endpoint itself. The tool therefore reports a `404` as a failure and names both possible causes in its message.

**The header is fixed in one place.** The tool attaches the beta value to every delete request, which removes one of those two causes.